**Computer use versions that Claude Sonnet 5 accepts**

Computer use is supported on Claude Sonnet 5 under two identifiers:

- `computer_toolset_20260801`, a toolset
- `computer_20251124`, a tool version

Both names refer to computer use. Neither should be confused with `browser_toolset_20260801`, which identifies the browser use tool that Claude Sonnet 5 also supports for tasks inside webpages.